**Q: I've done a few QuickDesign ads now, and I suspect the ending needs movement in both the image and the prompt. Am I reading that right?**

You are. The QuickDesign skill asks for two things in the closer, the final segment. One is an action-loaded reference image with the subject mid-gesture: pointing, mid-stride, head turning or hand reaching toward an object. It can be generated with nano-banana-2 if needed. The other is action lines with concrete motion verbs, such as "She lowers her hand from the wall, takes a small step back, and gives a soft shrug-smile". By contrast, the skill calls "she quietly looks at the wall, camera holds steady" a frozen recipe. It says always to design the closer with a small movement payoff.